**Worked example: filling in the Consensus Estimates Table**

Page 2 of the report produced by the S&P Global plugin's earnings-preview-single skill (GitHub repository anthropics/financial-services) opens with one table, labeled as a figure, that sets analysts' consensus beside the report's own estimates. Its columns are:

Metric | Consensus | Our Estimate | y/y Change

Four rows are fixed: Revenue, EPS (earnings per share), Gross Margin and Operating Income. Claude adds 2-3 key performance indicators that matter for the particular company, such as comp sales, eCommerce growth or membership revenue. No other part of the report serves as a guidance or estimates section, and the estimate data is not repeated elsewhere.

Suppose one row's y/y (year-over-year) change is -1.1%. The decline is small, but the skill allows no override based on interpretation. The sign of the number picks the CSS class:

| y/y change | Class | Color |
|---|---|---|
| Negative | `class="neg"` | Red |
| Positive | `class="pos"` | Green |
| Zero or N/A | `class="neutral"` | Not specified |

The -1.1% therefore gets `class="neg"` and is always red.

Below the table comes "Key Metrics Beyond Headline EPS", a bulleted list of 3-5 items. These are the measures that decide whether the quarter was good or bad apart from the EPS number. Each bullet says what the metric is, what consensus or management expects, and why it matters. The skill asks for specifics and gives this sample: "Walmart Connect ad revenue growth (consensus ~30% y/y, 3Q was 33%)".